**Messages that stall after the laptop lid opens**

Tomasz works on a remote build server from his laptop, often on a train with patchy signal. After waking the laptop, he would send Claude a message and watch it hang, so he got into the habit of quitting the app after every break.

His setup is an SSH session in Code in Claude Desktop, meaning a coding session connected to a remote host over SSH. Claude Desktop v1.21459.0 (2026-07-14) improved connection handling for these sessions in three ways. Messages no longer hung after the computer woke from sleep. Sessions recovered from repeated disconnects. A reconnecting indicator appeared while the connection was being restored. If Tomasz runs an older version, updating is the step to take. Afterward, the reconnecting indicator tells him the app is restoring the link to his server.